# Code review: a PowerShell script meant to uninstall Claude Code

A teammate submitted this script to remove a native installation of Claude Code on Windows:

```powershell
Remove-Item -Path "$env:USERPROFILE\.local\bin\claude.exe" -Force
Remove-Item -Path "$env:USERPROFILE\.claude" -Recurse -Force
```

**Comment 1: the version files stay behind.** A native uninstall removes the executable and the version directory. Add this after the first line:

```powershell
Remove-Item -Path "$env:USERPROFILE\.local\share\claude" -Recurse -Force
```

**Comment 2: nothing addresses `PATH`.** Tell users to open **System Properties > Environment Variables**, edit their user `Path` variable, and delete any entry ending in `.local\share\claude\bin`.

**Comment 3: the second line is configuration cleanup, and it needs a warning.** Removing Claude Code's configuration files wipes all settings, allowed tools, MCP server configurations, and session history. Move it to a separate, clearly labeled step. The full set is four commands, and the last two run from the project directory:

```powershell
Remove-Item -Path "$env:USERPROFILE\.claude" -Recurse -Force
Remove-Item -Path "$env:USERPROFILE\.claude.json" -Force
Remove-Item -Path ".claude" -Recurse -Force
Remove-Item -Path ".mcp.json" -Force
```

For a complete removal, the VS Code extension, the JetBrains plugin, and the Desktop app have to be uninstalled before this step, since each writes to `~/.claude/` and brings it back.

**Comment 4: state the script's scope.** These paths apply to native installations only, and Claude Code is uninstalled according to how it was installed. Add a note for anyone who finds that `claude` still runs afterward: they probably have a second installation, or a shell alias that an older installer left in place.